The Authentication events tab in the Claude Console offers a way to read the claims of an Idira Secure Workload Access (SWA) JWT-SVID when Python can't be run where the workload runs. Make a test call to the Claude API through Workload Identity Federation, then read the identity token's claims on that tab. Moving the Python check elsewhere may not work, because SWA doesn't issue a JWT-SVID to a debug container or host shell that the node group's policy doesn't match.